At the end of a release week, Hassan's mobile team has merged a pile of pull requests and deleted their remote branches. His local branch list is now hard to scan, but he hesitates to run an automated cleanup that deletes branches.

The README of Anthropic's Commit Commands Plugin for Claude Code speaks to both the timing and the risk of `/clean_gone`, its command for removing stale local branches. It recommends running the command periodically and calls it especially useful after merging multiple PRs. The moments it lists are after merging and deleting remote branches, when the local branch list is cluttered with stale branches, and during regular repository maintenance.

On risk, the README says: "Safe to run - only removes branches already deleted remotely". The branches it deletes are those marked [gone], meaning they were deleted from the remote.